**Trying a different protocol era for one MCP Inspector run**

Suppose a catalog or config file gives a server a `protocolEra` of `legacy`, and a developer wants to test it once against the 2026-07-28 revision of MCP. The MCP Inspector's CLI and TUI normally read the era from that file, but the value can be replaced on the command line for just that run. The option that does it takes `legacy`, `auto` or `modern` and is named `--protocol-era`:

```
--protocol-era modern
```